A backend engineer spends a morning refactoring in VS Code with Claude Code, and the conversation grows past 200K tokens. He leaves for a long meeting and wonders whether he should ask for a summary by hand before walking away.

Idle compaction handles this case. Claude Code 2.1.314 (October 30, 2026) brought it to VS Code and to Claude Desktop's Code tab: a conversation of 200K+ tokens that is left idle gets summarized. The summary is used on his next message only if the prompt cache has expired by then.

The same release widened where idle compaction runs. It began running for subscribers who have telemetry turned off, and on Bedrock, Vertex, Foundry and LLM gateways once the one-hour prompt cache is on. If his company reaches Claude through Bedrock, he needs the one-hour prompt cache enabled before idle compaction will run for him.